**System requirements listed by the video-sdk/windows skill**

The `video-sdk/windows` skill of the partner-built Zoom plugin for Claude gives these requirements for developing with the Zoom Video SDK for Windows:

- **Operating system:** Windows 10 (1903 or later) or Windows 11.
- **Architecture:** x64, which is recommended, or x86 or ARM64.
- **Visual Studio:** 2019 or 2022, in the Community, Professional or Enterprise edition.
- **Windows SDK:** 10.0.19041.0 or later.
- **.NET Framework:** 4.8 or later, for C# applications.